The manager of a three-branch pet grooming business asks for revenue per branch, cash on hand, best-selling products, wage costs and what customers still owe. Her books are in QuickBooks.

Each of those numbers has an assigned QuickBooks report in the report-builder skill of Anthropic's small-business plugin:

| Metric | QuickBooks report |
|---|---|
| Revenue by location or class | Profit and Loss (P&L) with a class or location split |
| Cash position | Balance sheet |
| Sales by product | Sales by product summary |
| Payroll expense | P&L payroll lines |
| AR aging | AR aging summary, always constrained |

AR aging means accounts receivable, the money customers owe, grouped by how overdue it is. That entry carries a condition: the skill tells Claude always to pass narrowing arguments, because an unconstrained aging call overflows the tool output limit on a mid-size ledger.